**Aggregate-only handling of restricted sessions in smart reports**

Aggregate-only handling is the privacy guardrail that governs individual sessions in Claude smart reports, a Claude Enterprise feature for analyzing team usage of Claude. In a report, clicking a workstream normally opens its sessions, each with a one-paragraph summary. When Claude identifies a session as involving a restricted topic, such as therapy or a whistleblower report, that session is used only for aggregate analysis, and the report doesn't show a session summary for it. This guardrail is always on and can't be turned off.